All models, both the Messages API and Managed Agents, and no note confining PDFs to base64-encoded sources: that combination describes three places to run Claude. They are the first-party Claude API, Claude Platform on AWS, and Claude Models on Google Cloud (Anthropic managed). The parenthesis in the last name matters, because the Google managed offering lists PDFs for the Messages API alone and accepts base64 sources only.